Claude Code's session agent "no longer available" warning has three fixes. You can re-create the agent file and resume again, using one of these paths:

```text
.claude/agents/<name>.md      (in the session's project)
~/.claude/agents/<name>.md    (personal agent)
```

Alternatively, resume with `--agent <name>` pointing at an agent that exists, which runs the session as that agent instead. When the agent is project-scoped and the session's original directory isn't trusted, run Claude Code in that directory once, accept the trust dialog, and resume again.